A debate-practice app has one helper agent arguing for a motion and another against, both typing live. All incoming fragments go into a single buffer, so the speeches interleave, and each panel keeps listening after its speaker has gone quiet.

With Claude Managed Agents (beta), each subagent's live preview arrives on its own thread stream, so two speakers mean two connections:

```
GET /v1/sessions/{sid}/threads/{tid}/stream?event_deltas%5B%5D=agent.message
```

Two client rules resolve the bugs. Run one accumulator, the piece of code that joins text deltas into a message, per connection, so the two sides never share a buffer. Then exit a thread stream's read loop when `session.thread_status_idle` arrives. Check that event's `stop_reason` on the way out, since `budget_reached` means the thread paused at the session's shared budget. If the app also previews the coordinator on the session-level stream, that connection gets its own accumulator too.